Both `healthy` and `last_checked_at`, the Admin API fields holding the result and time of the latest check on a customer-owned Amazon S3 bucket in Enterprise Frontier Safeguards (beta), are set by three events:

1. The bucket is activated.
2. The bucket passes Anthropic's check before being attached as `safeguards_storage`.
3. On Claude Platform, Anthropic's daily check reaches a result.

A daily check that ends without a result leaves the two fields as they were.